**Q:** First week with Claude, and fairly new to Go too. A teammate gave me the string `output-300k-2026-03-24` and said to "turn it on" for our batch. Where does it go?

**A:** That string is the name of a beta feature, and it goes in the `Betas` field of `BetaMessageBatchNewParams`, the struct used to create a batch through `client.Beta.Messages.Batches` in the Claude Go SDK. The field takes a slice of `anthropic.AnthropicBeta`, so even a single name sits inside a slice literal:

```go
Betas: []anthropic.AnthropicBeta{"output-300k-2026-03-24"},
```

Check your model before relying on this particular beta. It lifts the `max_tokens` cap to 300,000 for Message Batches API requests on supported models only, and neither Claude Opus 5.6 nor Claude Sonnet 5.6 is supported.